**Q: How can a caller-implemented trait in the `anthropic` crate grow?**

Only through methods that come with a default body, and that default has to be safe to fall back on. The CLAUDE.md of anthropics/anthropic-sdk-rust, the Anthropic SDK for Rust, gives the reason: existing wrappers do not forward new methods, so the default body is what is left for them.

Transports have a specific rule in the same file: "A new transport capability goes through `send`." These rules apply to traits that callers implement and are part of what the repository says a release may change.